**I work in media operations and wondered whether anyone in my industry shows up in Anthropic's write-up on Asana. What did they get out of it?**

One does, though it is not named. Anthropic's customer story on Asana describes a global media and entertainment company that turned to Asana to streamline its workflows for roadmapping and planning projects. The story credits Asana with three outcomes for that company: improved C-Suite escalations, smoother work handoffs, and automated routing of requests to the right projects and processes. The example appears as evidence of the impact of Asana's AI innovations across its customer base, and the story attaches no figures to these results.